Copying access keys onto a virtual machine feels wrong to the engineer deploying a birdsong-identification app's description writer, yet the process has to prove who it is when it calls Claude. The app runs on EC2 today and may move to containers.

Claude Platform on AWS accepts requests signed with AWS Signature Version 4 (SigV4), using credentials configured by a method the SDK supports. Besides environment variables and shared files, the AWS default credential provider chain includes:

- The EC2 instance metadata service (IMDS)
- ECS container credentials
- Web identity through `AWS_WEB_IDENTITY_TOKEN_FILE` and `AWS_ROLE_ARN`, for IRSA and GitHub Actions

IMDS matches the current EC2 deployment, and ECS container credentials would match a move to ECS. One command verifies that the credentials are working:

```bash
aws sts get-caller-identity
```